**Q: Clinical Trial Protocol skill, anthropics/healthcare: which file has the statistics, and which one is the whole protocol?**

Statistics are in `04_protocol_operations.md`, and the whole protocol is `protocol_complete.md`. Step 4 of the skill's workflow, named Operations, writes protocol sections 9-12, which cover assessments, statistics and regulatory content, to `04_protocol_operations.md`. Step 5, named Concatenate, is the last step. It combines all sections into the final protocol, `protocol_complete.md`, bringing together sections 1-6 from the Foundation step, 7-8 from the Intervention step and 9-12 from Operations. Even the combined file is a preliminary protocol, and the skill's README requires biostatistician review and sample size validation before a study proceeds.